Trussi AI is a plugin listed in the Claude marketplace. It connects a Trussi roofing CRM (customer relationship management system) to Claude, and its listing describes the aim as letting a team "run the business in plain language." With the plugin connected, a roofing team can find projects and customers, track its pipeline and schedules, pull dashboards and reports, and log updates, all without leaving the chat.